An agency on Claude for Government may want to keep one group's usage from drawing down another group's balance, which calls for separate billing accounts. It may want usage reported separately by bureau or program. It may also want product settings, seat tiers, or access rules to differ across parts of the agency. Each of these needs is met by creating additional organizations, for instance one for every bureau, office, or program. Running the entire agency as one organization is also an option.